`urlencode` from Python's `urllib.parse` builds the query string for the redirect that follows a pushed authorization request in Sign in with Claude (beta). `par` is the dictionary saved after the back end posted its values to `/v1/oauth/par`, and `CLIENT_ID` is your app's client ID:

```python
from urllib.parse import urlencode

AUTH = "https://auth.claude.com"

def authorize_url(par: dict) -> str:
    query = urlencode({"client_id": CLIENT_ID, "request_uri": par["request_uri"]})
    return f"{AUTH}/oauth/authorize?{query}"
```

Just two keys go into the query, since `auth.claude.com` already received the other values. Respond to the user's click with a 302 that points at the returned URL.